**Q: I never send a `thinking` parameter, so I figure the first content block from Claude Sonnet 5.6 is always the reply text. Safe assumption?**

It isn't. On Claude Sonnet 5.6, a request that omits `thinking` still runs with thinking, and any response can begin with `thinking` blocks. Code that reads `content[0].text` breaks whenever one of them comes first. Select blocks by their `type` field instead of their position. In the Python SDK:

```python
client = anthropic.Anthropic()

response = client.messages.create(
    model="claude-sonnet-5-6",
    max_tokens=4096,
    messages=[{"role": "user", "content": "..."}],
    output_config={"effort": "medium"},
)

for block in response.content:
    if block.type == "text":
        print(block.text)
```

This loop prints the answer whether the response opens with text or with thinking. Search your codebase for every index-based read of the first block before you switch models.